An `instance_url` in the token response narrows where a Claude Tag `oauth2_jwt_bearer` credential's access token can go: only to the host of that URL. Salesforce returns this field. Put the URL's host in the credential's `allowed_hosts`, the list of hosts that get the credential; leave it off and the token reaches no request at all. The rule applies in the Claude Tag API, a beta for Claude Enterprise organizations only.